Wain Kellum is the CEO of Canto, a digital asset management software company, which he joined in August 2022. According to Anthropic's "Voice of the CEO" customer story on Canto, he has since moved the company toward an agentic operating model. In that model Canto's own agents, built on Claude, perform go-to-market (GTM) functions, handle half of the support tickets, commit code, and close out manual work in finance.